Setting up an account, an email address or a permission is recurring administrative work in the Model Context Protocol (MCP) project, which also runs services for planning, voting and meetings. Improving that provisioning and improving those three services are both on the list of initial deliverables for the MCP Infrastructure Working Group. Setting the voting rules themselves is out of scope for that group.